`"pause_turn"` takes the place of `"end_turn"` as the `stop_reason` in a Claude API response when the model is still iterating at the moment the server-side loop hits its cap. That loop is the one Anthropic runs for server tools like `web_search`. The value means the work isn't complete, so an application should not present the response as a finished answer.